PostToolUse is a Claude Code hook event that fires immediately after a tool completes successfully. The script attached to it receives information about what happened, including the tool output, and matchers filter which tools trigger it. Anthropic suggests it for running Prettier, Black or gofmt after every file write, logging file modifications to an audit trail, triggering linters and showing warnings after code changes, and sending notifications when certain operations complete.